**Choosing between stateful and stateless agent calls (Claude Agent SDK, Python)**

A research task in which later questions depend on earlier answers needs an agent that remembers the conversation. Asking "What are the top AI startups?" and then "How are they funded?" fails with stateless calls, because the second question carries no context about which startups are meant. The Claude Agent SDK for Python provides this memory through the context manager `async with ClaudeSDKClient(options=ClaudeAgentOptions(...)) as research_agent:`. Responses read with `receive_response()` on that client each continue from the prior context. Independent sessions that share no state come from the `query()` function instead.